Priya runs operations at a mid-sized logistics company. The Claude plugins her team has tried assume tools and processes that differ from the ones her dispatchers and planners use, and she wants to know whether anything exists to help her shape plugins around her own company.

The Claude marketplace has a listing for this purpose: Plugin Management, found at claude.com/marketplace/plugins/cowork-plugin-management. It is itself a plugin, and its job is working on other plugins. The listing describes it this way: "Create, customize, and manage plugins tailored to your organization's tools and workflows." That covers Priya's case from three sides, since she could build a plugin for her company, adapt one to fit, or manage the ones her team has. To get it, she opens that marketplace page and selects "Add to Claude," a link that opens in a new tab.